**A test session shows no files after the rollout**

At a real-estate analytics firm, a developer has kept one long-lived agent session open for testing. The operations team has just finished enabling file movement for the firm's self-hosted Claude Managed Agents sandboxes on Kubernetes: the extra image is pushed, `sandbox.files.enabled` is `true`, and the chart upgrade succeeded. In the old session, though, the agent's rent summary still isn't downloadable, and the developer suspects a failed rollout.

This behavior is expected. File copying, which belongs to the Files API preview on self-hosted servers, doesn't reach a session that already had a sandbox when copying was turned on. To use it, the developer has to start a new session. There, files attached as session resources appear under `/mnt/session/uploads`, and files that the agent writes under `/mnt/session/outputs` can be downloaded by clients.